**Which model a new session starts on in Claude Desktop on 3P**

A new chat, task, or Code session in Claude Desktop on third-party (3P) opens on the default model, and this continues until the user selects a different model in the picker. When the administrator has configured a model list, position in the list determines the default. Making a model the starting point means placing it first in `inferenceModels`, as this Amazon Bedrock example does with `us.anthropic.claude-opus-5`:

```json
{
  "inferenceModels": [
    "us.anthropic.claude-opus-5",
    "us.anthropic.claude-sonnet-5"
  ]
}
```